**Q: When a linked customer runs out of credit I get `user_profile_not_billable`, correct? I'm wiring that to a "top up" email.**

That's the wrong code for it. In Linked billing (beta) on the Claude API, an account with no credit that can pay is refused with `linked_organization_spend_limit_reached`. The same code appears when the customer's spend through your app reaches their cap, and when their organization reaches its own monthly spend limit. Since one code covers three conditions, an email triggered by it should mention all three and not assume an empty balance.

`user_profile_not_billable` can mean that the customer's organization can't be billed, for example because it has no billing set up. On `/v1/messages`, both codes arrive in `error.details.error_code`.